So that company questions are answered once across the claude-for-legal plugins, the litigation-legal plugin creates the shared company profile when none exists at `~/.claude/plugins/config/claude-for-legal/company-profile.md`. The questions come after the user has chosen quick or full setup and heard the orientation. Answers are written according to a template in the plugin root, `references/company-profile-template.md`, and the user is told that the other legal plugins will read the saved profile and skip those questions. This step belongs to litigation-legal's `/cold-start-interview` skill.